**True or false: the Admin API for Claude Enterprise**

Each statement below concerns a Claude Enterprise (claude.ai) organization managed through the Admin API with an Enterprise Admin API key.

**1. The caller picks an invite's expiry date.**
False. `POST /v1/organizations/invites` sends the invitation email and returns the invite with an `expires_at` value set by the server.

**2. An invite can grant any organization role.**
False. The `role` field accepts `user` or `managed` and nothing else.

**3. Every Claude Enterprise organization can send invites through the API.**
False. Where an identity provider provisions users automatically (JIT or SCIM), the API cannot create invites.

**4. An invite never buys a seat.**
True. On plans whose members come from a finite seat pool, the invite claims a seat in the lowest tier with availability, and no parameter lets the caller choose a tier. With no seat free, the request fails with 400. Seats are added through the organization's plan management, and the request is then retried.

**5. An API sign-out has a different event name from a manual one.**
False. A completed request to sign a member out everywhere, a beta feature, is recorded as `org_user_trusted_devices_revoked`. The **Sign out everywhere** action on the Members page records that event too. Owners find it in the audit log export that they download in claude.ai.

**6. The audit log shows sign-outs that were interrupted.**
False. A request that stops partway appears only in the Activity Feed, with `completed` set to `false`. The Activity Feed entry exists when the organization has the Compliance API, and for a completed sign-out it counts the trusted devices and sessions that were ended.